**Q: How do I make my Claude Code mod add its own slash command, say `/gallery`?**

Register it when the session starts. The mod's entry module exports a function `register(on)`, and `on` attaches handlers to events. Handle `session.start`, call `$.command.register` with a name and description, then return `next(e)`:

```javascript
export function register(on) {
  on('session.start', async ($, e, next) => {
    await $.command.register({ name: 'gallery', description: 'Open the sample pane' })
    return next(e)
  })
}
```

The `name` is written as `gallery`, without the slash, and users type `/gallery` at the Claude Code prompt. This handler adds the command. What happens when someone runs it, such as opening a pane, goes in a separate handler for the `command.run` event.